**Update Bundle Repositories with a reused name: three lists, three results**

Update Bundle Repositories gives different results once a Bundle's `acme/api` is renamed `acme/api-v1` and another repository takes `acme/api`. These apply to the write access list in the beta Claude Tag API, which only Claude Enterprise organizations can use:

- `["acme/api"]` returns `repository_renamed`, mapping `acme/api` to `acme/api-v1`.
- `["acme/api-v1"]` changes nothing.
- `["acme/api", "acme/api-v1"]` grants both repositories.

Granting only the newcomer takes the two-entry list first, followed by `["acme/api"]` in a second request.